A travel-gear retailer's product advisor uses Claude Opus 5.6 on Vertex. A developer has clearer wording for the `check_stock` tool and hopes to push it into chats that are already open.

Redefining a tool under its existing name takes a `tool_addition` block whose `tool` is a `tool_definition`, and that requires the `inline-tools-2026-09-15` beta. The beta is offered on the Claude API, Claude Platform on AWS, Claude Models on Google Cloud (Anthropic managed) and Microsoft Foundry. On Vertex and Bedrock Mantle the only header for mid-conversation tool changes is `mid-conversation-tool-changes-2026-07-01`, which adds and removes tools by reference.

Without the inline beta, no block can alter a tool under the same name. The advisor therefore keeps each tool's text frozen for the life of a conversation and ships the new wording in new conversations. Rewriting the entry in `tools[]` is no substitute, since it restarts the cache and invalidates earlier thinking blocks.